Code that set a memory store to read-only by number on self-hosted Claude Managed Agents 0.16.0 gets read-write permission on later releases, and the reverse happens too. No error appears, because those releases swapped what the numbers mean. To get the permission you intend, stop sending numbers and use the named values `read_only` and `read_write` for the memory store's `access`.